**Does the text editor tool have to be the only tool?**

*Someone told me Anthropic-defined tools have to be sent alone, so I've been making a separate Messages API call just for Claude's text editor tool. Necessary?*

It isn't. The text editor tool (`str_replace_based_edit_tool`) can be used alongside other Claude tools in the same request. Two checks apply when you combine them.

First, match the tool version with the model you're using. Second, account for the additional token usage of all the tools included in the request, not just the editor. The editor's own share, with `text_editor_20250728`, is 974 input tokens on Claude 4.7 and later models and Claude Mythos Preview, or 745 on Claude 4.6 and earlier models.